**Q: My export of Code Artifacts from the Compliance API stops as soon as a page comes back empty. That means I've reached the end, doesn't it?**

No. Pages from `GET /v1/compliance/apps/code/artifacts` can be short or empty while `next_page` is still set, so continue until `next_page` is absent. A response with `has_more: true` carries an opaque token in `next_page`, such as `cGFnZV90b2tlbl9leGFtcGxlXzE3MzQ1Njc4OTA=`. Pass it as the `page` query parameter on the next request:

```bash
curl -G https://api.anthropic.com/v1/compliance/apps/code/artifacts \
    --data-urlencode 'page=cGFnZV90b2tlbl9leGFtcGxlXzE3MzQ1Njc4OTA=' \
    -H 'anthropic-version: 2026-10-21' \
    -H "Authorization: Bearer $ANTHROPIC_COMPLIANCE_API_KEY"
```

Don't parse or interpret the token, because its format may change without notice. Results are sorted by Artifact identifier, so an Artifact published during your export may land before the cursor and be omitted. For an export that is complete at a point in time, enumerate again once publishing has stopped.